**The API behind my MCP tool sometimes leaves fields out. What's a tidy TypeScript way to shape those records?**

Two patterns appear in the sample handler of Anthropic's mcp-builder Node/TypeScript guide, written for v1 of `@modelcontextprotocol/sdk`, where it maps API results into output records:

```typescript
users: users.map((user: any) => ({
  id: user.id,
  name: user.name,
  email: user.email,
  ...(user.team ? { team: user.team } : {}),
  active: user.active ?? true
})),
```

The conditional spread adds `team` only when the user has one, and otherwise spreads an empty object so that the field is absent. The `??` operator supplies a default, so `active` becomes `true` when the API gives no value for it. One pattern omits a missing field, and the other fills it in.